**Q: tau2-bench sweep with `eval-audit-and-sweep`: where do the metrics come from, and what are the plot files called?**

They come from `results.json`. The skill, written for Anthropic's "Picking the Right Model" workshop at Code with Claude, has a companion file for Sierra's tau2-bench (`references/tau2-bench.md`) that tells Claude how to read four things from that JSON file: pass rate, `agent_cost`, output tokens and generation time. The same companion file explains how to emit the sweep's three plots, whose filenames are:

```
sweep_tokens.png
sweep_cost.png
sweep_latency.png
```